Victor, who automates reporting for a retail group, describes his figures to Claude in sentences: "In the first quarter revenue came to 12.5 million dollars, and in the second quarter it rose to 13.2 million." His input token counts are higher than he would like.

When data goes to Claude Skills for file generation, such as the Excel Skill (`xlsx`) in the beta Skills API, structured data is the more economical form. The Claude Cookbook notebook "Claude Skills for financial applications" (October 15, 2025), a Python example on `claude-sonnet-5-5`, notes that JSON or CSV is more token-efficient than prose. Victor's sentence becomes:

```text
quarter,revenue
Q1 2024,12500000
Q2 2024,13200000
```

He can compare the two prompt styles by printing the usage fields of each response from the Anthropic Python SDK:

```python
print(f"Token Usage: {response.usage.input_tokens} in, {response.usage.output_tokens} out")
```